When a harness replays earlier assistant turns to the Claude API with a thinking block missing from the middle, or with blocks reordered, models with preserved thinking (Claude Fable 5.1 and Opus 5.5+, for example) fail the block after the gap. The migration script `prefix_diff.py` reports this on a dedicated chain line, and it does the same when summarized messages have not been removed. Treat that line as a break: it is included in the exit status and is not merely advisory. It is the `!` line, printed as `CHAIN-BREAK`.